**Questions and answers: new hires and scale in Advantage Solutions' use of Claude**

*What is Advantage Solutions?*
It provides retail solutions for consumer packaged goods brands and retailers across North America, with 60,000 frontline teammates who demo products and restock shelves.

*What does "time to first shift" refer to?*
It is the stretch between a new hire accepting a job and starting work. Bethany Miles, Chief AI Officer, described it as a gap between saying yes to Advantage and starting a first shift, and said the company wants to close it.

*Why does Advantage want it shorter?*
In Miles's words, "The sooner someone's trained and on the floor, the better it is for them, and the better we show up for our clients."

*How is Claude involved?*
Claude Code is being used alongside Tenex, the AI transformation firm that is Advantage's partner, to redesign the channels through which Advantage communicates with new hires. The goal is a compressed timeline to the first shift. The effort is a workforce operations push.

*How large is the wider deployment?*
According to Anthropic's case study, Advantage is taking Claude Enterprise from a 150-person pilot to thousands of users. Marketing, communications and other functions have been added, and the rollout will continue through the end of 2026.

*Which area gets the most attention?*
Workforce operations remains the largest focus, though Advantage intends to bring Claude to operational opportunities throughout the business.